Support tickets at a software company are triaged by Claude Opus 5.5, which can call lookup functions and then returns a JSON verdict. To keep prompts lean, the developer assembles a different function list for each ticket. The verdict format never changes, yet slow starts keep appearing.

The shifting function list is a cause. This request combines two Claude API features: structured outputs, which take a JSON schema for the response, and tool use, which gives Claude functions to call. On Claude 5.5 and earlier models such as Claude Opus 5.5, the API compiles the schema into a grammar and caches it. When a request uses both features, changing its set of tools invalidates the grammar cache, just as changing the schema's structure does.

Sending the same set of tools on every ticket avoids that invalidation. Edits limited to `description` fields leave the cache intact.